A marketing operations lead at a travel booking company is deciding whether one Claude integration can reach enough of the team's Braze work to be worth adding. His colleagues handle different things: one watches performance numbers, another maintains product data, and a third looks after images and email layouts.

The Braze connector for Claude, listed in the Claude marketplace, covers a broad range. It provides access to Braze tools across 16 categories. The categories named on the listing are campaigns, canvases, catalogs, events, KPIs, templates, and the media library, followed by "and more", so those seven are only part of the 16. He can match colleagues to categories: KPIs for the performance watcher, catalogs for the product data, and templates and the media library for the designer. Write support is narrower than this access, limited to content blocks, email templates, and media library asset uploads.